One lump called "Other" swallows all unlabeled Claude spend in a chemical distributor's budget app, and managers want to know what is inside it.

Grouping the Usage and Cost Analytics API report by both project and project tag splits the lump into its two expected kinds. These reports are in beta under the header `analytics-usage-cost-2026-08-24`.

In such a report, a row with no project ID has no tag value either. It holds things such as usage outside any project. A row that has a project ID but no tag value is different: it holds usage in a project that had no value for the tag when the usage occurred. An upgraded project whose tags weren't copied is one example.

A report that includes chat and session tags is a separate case, diagnosed through its `null` `tags.claude_apps` values.